How a tool's output comes back in MCP

Suppose Claude needs a tool that a Model Context Protocol (MCP) server provides. The tool is run by the server, so the MCP client has to ask for it and receive the output in a reply. Two JSON messages cover this exchange. The client's outgoing message is named "Call Tool Request", and the server's response, sent after it has processed the request and run the tool, is named "Call Tool Result".